**Why the Docker socket defeats the TypeScript Agent SDK sandbox**

Giving sandboxed processes the path `/var/run/docker.sock` hands them, in effect, full access to the host through the Docker API, and sandbox isolation is bypassed. The risk is general: a Unix socket can lead to a system service whose reach extends beyond the sandbox. Each socket should therefore be strictly necessary, with its security implications understood, before it is permitted. In the TypeScript Agent SDK, sockets are permitted by path, on macOS only, through a `string[]` in `SandboxNetworkConfig` that starts empty: `allowUnixSockets`.